### VPNs, proxies and firewalls that cut Claude Code off from the API

A VPN that blocks `api.anthropic.com` can stop Claude Code from opening a connection to the API, and so can a missing internet connection or a mandatory corporate proxy left unconfigured. Firewalls need attention too, since every host in Claude Code's network access requirements has to be allowed through. Claude Code handles intermittent connection failures with automatic retries. The no-internet, VPN and proxy conditions are the common reasons behind the errors known as `Unable to connect to API`.